# Worked example: how much of a connector's traffic is read-only?

An administrator on a Claude Enterprise plan, holding an API key with the `read:analytics` scope, wants the balance of reads and writes for one connector. She calls the Claude API's Get Connector Usage endpoint:

```
GET /v1/organizations/analytics/connectors?date=2026-06-10&filter[]=connector_name:github
```

Suppose the row contains these illustrative values:

```json
{
  "read_call_count": 300,
  "write_call_count": 100,
  "unclassified_call_count": 600
}
```

The buckets depend on a trusted read-only annotation on the tool call. Calls that it marked read-only go to `read_call_count`, calls that it marked not read-only go to `write_call_count`, and calls without a trusted annotation go to `unclassified_call_count`. All three count calls, not distinct users. Every call recorded on a classified surface falls into exactly one bucket, so the day's classified calls total 300 + 100 + 600 = 1,000.

Reads make up 300 of the 400 annotated calls, or 75%. That ratio describes only 40% of the day's classified activity, and exposing this coverage is the purpose of `unclassified_call_count`. A large unclassified share is common, because the MCP spec makes the annotation optional and the annotation is discarded when connector access controls are active. Calls from Cowork clients that predate annotation forwarding are unclassified as well.

The date also matters, since classification runs forward only from a separate start day on each surface:

| Surface | Classified from |
|---|---|
| Claude in Office | 2026-05-29 |
| Claude Code | 2026-05-30 |
| claude.ai | 2026-06-01 |
| Cowork | 2026-06-02 |

Her day, 2026-06-10, falls after all four. Had she asked for 2026-05-31, only Claude in Office and Claude Code would have been classified surfaces.